**When a connected remote MCP server turns `"pending"` again**

Seeing a remote MCP server go from `"connected"` to `"pending"` partway through a Claude Agent SDK session doesn't mean the application altered anything. Claude Code sets that status during a reconnection, with no configuration change involved. Code that tracks these external tool servers should treat `"connected"` as a value that can change later. The change becomes visible on a later call to the status method, which is `mcpServerStatus()` in TypeScript and `ClaudeSDKClient.get_mcp_status()` in Python.